**Q: Ran `run_velocity_analysis`. How do I plot the results?**

The veloVI reference in the scvi-tools skill of Anthropic's bio-research plugin draws two plots from the pipeline's output: velocity streamlines and latent time, both on the UMAP. In this code `scv` is scvelo and `sc` is scanpy.

```python
adata_velocity, model = run_velocity_analysis(adata)

scv.pl.velocity_embedding_stream(
    adata_velocity,
    basis="umap",
    vkey="velocity",
    color="cell_type"
)

sc.pl.umap(adata_velocity, color="latent_time")
```

The streamline plot is colored by `cell_type` and reads velocities through `vkey="velocity"`, which matches the layer that `run_velocity_analysis` writes. The second plot colors cells by `latent_time`, the pseudotime from velocity that the function stores in `obs`. Pass the returned object, `adata_velocity`, because the function works on a copy of its input.